Reading a Claude Enterprise chat through the Compliance API tells a reviewer that Claude delegated a task in a cloud session, what came back, and which files and artifacts the subagent created or sent. The steps in between, including connector and web calls, are not there. They are recorded, without any label tying them to the subagent, in the remote session transcript. Even there, calls made within a skill or a nested subagent that the subagent runs may not always appear.